If a Claude API error tells you to "enable thinking" after you tried to turn it off, the fix it has in mind is adaptive thinking: omit `thinking`, or set it to `{"type": "adaptive"}`. A message saying "thinking is disabled" can also appear for a request that sent `"between_tools"`, because the phrase covers that type too. The status code for these errors about `"disabled"` and `"between_tools"` is 400, and the error type is `invalid_request_error`.